**Q: I'm new to OAuth and want the theory before any code. What background reading does the Zoom plugin's auth skill give me?**

Start in the `concepts/` folder of the `zoom-oauth` skill, which ships with the partner-built Zoom plugin in Anthropic's knowledge-work-plugins repository. It has five files. `oauth-flows.md` describes the four flows: Server-to-Server (S2S), User, Device and Chatbot. `token-lifecycle.md` covers expiration, refresh and revocation. `pkce.md` explains PKCE (Proof Key for Code Exchange), the security measure for public clients, meaning apps like mobile or single-page apps that can't keep secrets. `scopes-architecture.md` compares Classic scopes with Granular scopes. Finally, `state-parameter.md` shows how the `state` parameter provides protection against CSRF (cross-site request forgery).